Build engineer Noor has ninety days of resolved outages and no idea how many playbooks they should become. Phase 1 (Mine) of the `oncall-setup` skill in Anthropic's oncall-kit gives Claude a target. It collects resolved incidents from the agreed sources only, noting for each the triggering alert, the thread, who responded, what they checked, the stated root cause, the fix and the time to resolution. It then clusters them into failure classes, aiming for 3–7 classes that cover at least 80% of incidents. Anything left over goes in an `uncategorized` list and is not forced into a class, so Noor's one-off oddities stay separate. Classes are named by symptom and not by root cause: "merge queue stalled", not "the Redis bug".